**Checking which launch command Claude Code resolved**

After setting a launcher with `CLAUDE_CODE_PROCESS_WRAPPER`, two questions help in diagnosing a failure: which launch command Claude Code resolved, and whether the background service that is already running matches it. Inside Claude Code, `/status` answers both, showing the resolved command in its Self-exec entry and raising a warning on a mismatch. A person working from a shell can run `claude daemon status` instead.